What causes a self-hosted Claude Managed Agents server to email you about an agent or pause it after a session review? The email follows a daily check that discovers new sessions of the relevant level, provided email is set up. The pause follows a check that counts at least three such sessions in 24 hours, and it requires automatic pause to be turned on. In both cases, the level that risk detection acts on is high risk.